**Approved Monday, rerouted Thursday: were the days between covered?**

*Q:* Anthropic approved our end customer's application for zero data retention (ZDR) on Monday. We switched their Claude API requests to our ZDR workspace on Thursday. They believe ZDR began Monday. Who's right?

*A:* ZDR began Thursday. Anthropic's approval sets which end customers can use ZDR on the Covered Models that your terms cover, but it doesn't reroute anything. Requests that went through your workspace with 30-day retention in between weren't under ZDR. Zero data retention applies only after you move the end customer's traffic to the workspace with ZDR, which you do once the `data_retention_exemption` status on their user profile is `active`. Tell each end customer this, so that they know which event starts ZDR.